Per-user logic stays in the app's own code when an iOS or macOS app calls the Claude API directly with an attested token. The reason is what the token represents: it shows that a genuine build of the registered app is calling, and it says nothing about who the end user is. This is how App Attest works, the authentication method available in the Claude for Foundation Models Swift package (beta).